The English language arts reference of Anthropic's `k12-lesson-differentiation` skill describes grades 3–5 as "the highest-risk grade band for misidentification". Its explanation is that a student who appears to have a comprehension problem may actually have a fluency gap. The warning sits within rule R3.5, the K–5 check in which Claude determines a below-level student's likely barrier before selecting scaffolds.